In Anthropic's claude-for-legal repository, the `vendor-ai-review` skill notes that builder context adds a layer to a review of vendor AI terms. When a company is a builder, using a vendor's model as a foundation, the vendor's terms also govern what the company can offer its own customers, and some terms prohibit certain downstream uses. The skill therefore says to check use restrictions against the product roadmap, not just current internal workflows.